**Managed Agents environment config for an agent that never needs to reach the internet?**

Use an `anthropic_cloud` environment with networking set to `limited`. In Claude Managed Agents, the environment is the container where the agent's tools execute, and you create it separately from the agent. With the Python SDK's beta namespace:

```python
environment = client.beta.environments.create(
    name="otel-cookbook",
    config={
        "type": "anthropic_cloud",
        "networking": {"type": "limited"},
    },
    betas=BETAS,
)
```

Here `BETAS` is the beta list you pass on Managed Agents calls. This configuration suits work with no outbound network need, such as using bash to compute the days between two dates. Pass the resulting `environment.id` as `environment_id` when you call `client.beta.sessions.create`.